Nadia, a consultant, uses an Agent SDK agent to review clients' codebases and report on code quality. The agent should never change a file, and so far her only safeguard is a line in the prompt asking it not to.

A read-only mount enforces this at the filesystem level. When an agent in a Claude Code or Agent SDK deployment has to analyze code without modifying it, the directory is mounted with the `:ro` suffix:

```bash
docker run -v /path/to/code:/workspace:ro agent-image
```

Read-only does not mean hidden. The agent can still open everything in the mount, so credentials stored there are exposed. Before mounting, Nadia should exclude or sanitize sensitive files such as `.env` or private keys. She can also consider copying just the source files the review needs into a separate directory, or filtering the contents with `.dockerignore`-style rules.